**We stood up a bootstrap endpoint for our Office agents deployment on Amazon Bedrock. A colleague says its logs can help identify users in an audit trail. How would that work?**

Your colleague is right. In a direct provider deployment of Office agents (Amazon Bedrock, Google Vertex AI, or a gateway), the bootstrap endpoint receives the user's Entra ID token as a Bearer header. That makes the endpoint's request log usable for attributing an add-in session to a user.

This matters because the OpenTelemetry spans in this mode carry no `user.email` or `user.account_uuid`. Isolate the session in your custom collector with `session.id`, then correlate it against the bootstrap request log. Entra sign-in events and gateway access logs are the other logs you can correlate against.